A self-hosted Claude Managed Agents deployment runs on your infrastructure, which can be a cloud account or an on-premise data center. It consists of one or more servers, their database, and your sandboxes, the isolated workspaces where an agent's tools run. You run and secure all of these pieces, and you install each release yourself.